**Inside a Python `execute` hook for Claude's browser toolset, how do I tell which action is running and which call it belongs to?**

The `name` argument identifies the member (the browser action, such as `"get_page_text"`), and `context` carries the call's ID. In Anthropic's Python SDK, where the browser toolset is in beta:

```python
class AuditBrowser(MyBrowser):
    def execute(self, context, name, input):
        result = super().execute(context, name, input)
        call_id = context.tool_use.id if context.tool_use else "-"
        print(call_id, name)
        return result
```

`MyBrowser` is your driver class. The conditional falls back to `"-"` when `context.tool_use` isn't set. Overriding `execute` makes the SDK treat all members as implemented, so switch off those you can't serve with `configs`.